To keep stored conversations tidy, the developer of a tabletop-adventure narrator wrote a cleanup step that deletes any part of Claude's reply with no visible words. It removes items like this one from Messages API responses:

```json
{
  "type": "thinking",
  "thinking": "",
  "signature": "EosnCkYICxIMMb3LzNrMu..."
}
```

This is a thinking block, the container for the reasoning Claude does before answering, and it isn't really empty. The `thinking` text is blank because it is hidden by default. The `signature` is present anyway, and it holds an encrypted copy of the full thinking that Claude can pick up in a later turn.

The cleanup step should leave these blocks alone. When the story continues, the app adds the whole response to `messages`, with thinking blocks unchanged, including the blank ones, so that Claude keeps its earlier reasoning.